A fixed set of built-in tools survives when a Claude Code subagent's tool set is reduced: `Read`, `Edit`, `Write`, `NotebookEdit`, `Grep`, `Glob`, `Bash`, `PowerShell`, `REPL`, `WebFetch`, `WebSearch`, `Skill`, `ListSkills`, `SearchSkills`, `ListPlugins`, `SearchPlugins`, `ToolSearch`, `TodoWrite`, `EnterWorktree`, `ExitWorktree`, `Monitor`, `TaskStop`, `SendMessage`, `Artifact`, and `LSP` (unavailable to these subagents in versions earlier than v2.1.280). All MCP tools survive too, and `SubagentHandback` does when the subagent reports through it. This is the set kept by a subagent running in the background, which is the default.